Kenji, an office manager, brought his exported Claude data into the app on his computer and afterwards deleted the zip file from his downloads folder. He figures no other copy of the export exists on the machine. In Claude Desktop on third-party (3P), there is one more place to check. The `import-bundles/` folder in the application-data directory holds the unzipped copy of a Claude Desktop export that a user chose to import. To find it, he opens the application-data directory for his platform: `~/Library/Application Support/Claude-3p/` on macOS, `%LOCALAPPDATA%\Claude-3p\` on Windows, or `~/.config/Claude-3p/` on Linux. The `import-bundles/` folder sits inside it, and deleting the download did not touch that location.